**Q: We're a small team with just a Claude Console organization and no Enterprise parent. How do we get a key for the Compliance API's chat and file endpoints?**

You can't with that setup. The content endpoints of the Compliance API, including chats and files, require a Compliance Access Key, and a standalone Claude Console organization (one with no parent organization) cannot create one. Those endpoints are therefore unavailable to you. The Activity Feed, which records organization events, uses a different route: if your organization is eligible, an organization admin enables the Compliance API and then creates a Console Admin API key, which carries `read:compliance_activities` when it is created while the API is enabled.